Someone who wants to question Claude about how a website is performing, or about the visitors it gets from organic search, can do so by way of Windsor.ai. The Claude marketplace carries a plugin built for this purpose. Its name is Windsor.ai for Web Analytics, and its page is found at claude.com/marketplace/plugins/windsor-ai-for-web-analytics.